A people operations lead has just finished one task on a project to employ staff abroad. She suspects that other tasks were waiting on it, but she can't recall which, and she doesn't want them sitting idle.

The `expansion-update` skill in Anthropic's employment-legal plugin, from the claude-for-legal repository, builds this check into its update step. When Claude applies the user's updates to the expansion tracker, the file listing the project's items and statuses, the instruction reads: "For any item newly marked `done`, check whether it unblocks other items and flag those as now actionable."

She runs `/employment-legal:expansion-update` with the country name and reports the finished task when asked what has changed. If marking it `done` frees other items, those are flagged as ready to act on. The dependency logic behind this lives in the plugin's `international-expansion` reference skill.